**Recurring triage agent, eval runs, a backfill. Rank my free savings?**

*Nobody watches these Claude jobs run. What matters most?*

Put prompt caching first and the Batch API second. For unattended agent work, batching is the second-largest free cost lever on the Claude Platform, behind only caching. All three of your workloads are the kind it suits: evaluation runs, backfills, and scheduled jobs such as a recurring run of an issue-triage agent. The Batch API removes 50% from every token, cached ones included, provided results arriving any time within 24 hours is acceptable. Check how the agent is hosted first, because batching does not combine with Claude Managed Agents sessions, fast mode, or message threads.